**When a change to a Managed Agents session takes effect, and how it is recorded**

Configuration changed through an UpdateSession request in Managed Agents (beta, Claude API) starts to apply at the session's next turn. Provided the request altered one field or more, the session logs the change as an event. That record is not a complete copy of the session: of `agent`, `budget`, `metadata` and `title`, it includes just the changed ones, with `processed_at` giving the time the update was applied. Its type is `session.updated`, and List Events can filter for it:

```
GET /v1/sessions/{session_id}/events?types[]=session.updated
```